MCP tunnels, which let agents reach Model Context Protocol (MCP) servers in a private network, are supported in two places: Claude Managed Agents and the Messages API. Organization admins manage them from the Claude Console. Anthropic announced the feature as a research preview, and its May 26, 2026 recap of Code w/ Claude London directed interested teams to request access.